After setting up an alert script, a sales engineer gets a notification for every message that arrives, though she only cares about one sender. She searches the configuration object for a place to enter an address and finds none.

That is expected for listeners in the email-agent demo of Anthropic's claude-agent-sdk-demos repository. Listeners are event-driven TypeScript scripts, and their `ListenerConfig` holds only `id`, `name`, `description`, `enabled` and `event`; it has no filter fields. Filtering belongs inside the `handler` function, as an early return placed before any call to the `context` methods that take action:

```typescript
export async function handler(email: Email, context: ListenerContext): Promise<void> {
  if (!email.from.includes("example@email.com")) return;

  await context.notify("Notification message", {
    priority: "high"
  });
}
```

She swaps in her sender's address. The handler still runs on the `email_received` event, but it exits at the first line for everyone else.